**Worked example: following customer feedback through Command by Asana**

An automated coding loop gathers customer feedback from various channels, synthesizes it, and triggers coding agents to turn it into pull requests. When Asana ran such loops on its own product, automatically generated changes bloated its cycles, and cycle times and releases slipped. Chief Product Officer Arnab Bose summarized the lesson in Anthropic's September 29, 2026 article on Asana: "Code generation is now no longer the bottleneck." He continued, "The bottleneck is around planning, decision-making, and refinement." Asana's engineering organization now manages the loop with Command by Asana, a product for managing large engineering teams.

Consider one comment posted in a team's feedback channel in Slack.

**The team.** It works in a Command team space, which holds a group of 10 to 12 engineers on one product.

**Intake.** An agent turns the comment into a ticket on the team's unplanned board, where it joins tickets pulled from customer feedback.

**Selection.** The ticket enters the cycle only if people decide to move it there.

**Forecast.** Command predicts time to completion for the cycle in three estimates: optimistic, balanced and conservative.

**Assignment.** The ticket goes either to a person or to a coding agent.

**Diagnosis.** Suppose the release falls behind. All the cycle data sits in one place, so a manager can ask in chat why the release is off track and which tradeoffs would recover it. Command replies from the data, stating what is driving the signal and which changes to trade.

**Oversight.** Everything here is exposed through Asana's MCP server, the connection that lets an assistant like Claude read it. Bose or his CTO counterpart can therefore ask Claude what's on track without opening Command.